**If our court's local rules were never loaded, what does the legal-clinic draft skill do with the caption?**

It falls back to the state default and marks the caption for checking. The `/legal-clinic:draft` skill, in Anthropic's claude-for-legal repository, tells Claude to format a caption under the state and local court rules for the jurisdiction set in the clinic's CLAUDE.md configuration file. When local rules were ingested at cold-start, Claude uses them. When they weren't, the state default format goes in along with this flag:

```
[VERIFY CAPTION: local rules not loaded — confirm format against [Court]'s current rules]
```

That flag directs the student to compare the caption with the named court's current rules.